**Will my server connect differently in the MCP Inspector's CLI than in its web UI?**

*I figured the browser, command-line and terminal versions were three separate implementations, so I expected to redo my config and OAuth setup for each one.*

That isn't how they are built. The MCP Inspector's Web, CLI and TUI clients sit on one shared core, so a connection acts the same whichever you use. They have the same transports, read the same configuration files, and use the same OAuth state on disk. They also handle protocol-era negotiation the same way, meaning the choice between legacy operation and the modern 2026-07-28 version of the Model Context Protocol. Command-line flags are a separate matter, since the three clients don't all define the same ones.